Priya built a terminal dashboard for a code-audit agent in Python. Whenever Claude hands work to a subagent in the background, her screen shows a static spinner for minutes and testers assume the app has hung.

The Python Agent SDK emits `TaskProgressMessage` periodically while a background task runs. It is a dataclass that subclasses `SystemMessage`. It carries `task_id`, `description` (the current status description), `usage` (a `TaskUsage` with tool calls, elapsed time and tokens), `uuid` and `session_id`. Two optional fields, `tool_use_id` and `last_tool_name` (the name of the last tool the task used), default to `None`, so Priya supplies a fallback when printing them.

```python
async for message in query(prompt="Audit this repository"):
    if isinstance(message, TaskProgressMessage):
        tool = message.last_tool_name or "no tool yet"
        print(message.task_id, message.description, tool)
```

Keying each dashboard row by `task_id` lets later updates overwrite the right line.